A person who wants one memory that they and their team's AI tools can both read from and save to can find a plugin for this in the Claude plugin marketplace, under the name Dazzer. Using it involves signing in with a Dazzer account once the AI is connected to Dazzer. Along with that connection, the plugin supplies skills that hold Dazzer's own rules for how the memory is used.